# Version reference: when updating Claude Code changes `Prompt is too long`

`Prompt is too long` means a request exceeds the model's context window. Several older Claude Code versions mishandled it, often in compaction, which summarizes conversation to free space. Compare your version and setup with this list.

- **Before v2.1.217, on Amazon Bedrock.** Bedrock's wording, `Input is too long for requested model.`, went unrecognized. Auto-compact never started on it, and `/compact` hit the same error. Claude Code now treats both wordings alike.
- **Before v2.1.228, behind a Claude apps gateway.** The token `capability_rejected: prompt_too_long`, sent when a cloud upstream rejects the request in the provider's own error shape, did not trigger auto-compact. It now counts as `Prompt is too long`.
- **Before v2.1.269.** Compaction failed if no whole exchange could be summarized, and the error returned every turn. Automatic compaction normally summarizes the oldest exchanges and keeps the newest. As a last resort it now keeps your newest prompt verbatim and summarizes the rest, or summarizes everything when the conversation doesn't end with your prompt.
- **Before v2.1.299, with a custom `ANTHROPIC_BASE_URL`.** The turn ended with `Prompt is too long · automatic compaction failed` near the assumed 200K window, with no request sent. Update, or set the model's context window. A warning about an unrecognized model ID can name the assumed window, which you should correct if the real one differs.
- **Before v2.1.304.** Stopping Claude during compaction could end the turn with the error. The conversation is unchanged and still needs compacting, so run `/compact`, resend and update.
- **On v2.1.305, with many MCP tools and a direct Anthropic API connection.** The error could conceal an unrelated 400 or 422. Version v2.1.306 or later shows the original.